High school debaters get marked down for unsupported claims, so a debate prep app must show where each point in a brief came from. The developer's prompt begs Claude to name its sources, and the app then parses the prose for them.

The web fetch tool, which retrieves the articles and PDFs that students link, offers citations for fetched content. They are optional, and the developer turns them on in the tool definition of the Messages API request. With the Anthropic Python SDK:

```python
import anthropic

client = anthropic.Anthropic()

response = client.messages.create(
    model="claude-opus-5-6",
    max_tokens=4096,
    messages=[
        {
            "role": "user",
            "content": "List the arguments made at https://example.com/op-ed",
        }
    ],
    tools=[
        {
            "type": "web_fetch_20250910",
            "name": "web_fetch",
            "citations": {"enabled": True},
        }
    ],
)
```

In raw JSON the setting reads `"citations": {"enabled": true}`. Managed Agents differ: web fetch is on by default in the agent toolset there, without `citations`.